Before a rebrand of a live Linked billing app in the Claude Platform OAuth beta, consider who is about to link. A new name or logo, like a new homepage or redirect URI, means only test users can make new connections until Anthropic approves the edit, and the limit remains if Anthropic rejects it. Updating the app's permissions or its client authentication doesn't start this process, and neither does any edit when Anthropic invoices your organization for API usage (invoiced billing). While Anthropic reviews the change, the Claude Console shows the status **In review**.